**Our team's internal upgrade checklist for the Anthropic Python SDK (0.x to 1.x) was written from memory. What should I verify it against?**

Check it against `MIGRATION.md` in the `anthropic` Python SDK repository. That file is the authoritative change list for the 0.x to 1.x upgrade. Where your checklist, or any other guide, says something different, follow `MIGRATION.md` and note the discrepancy for your team.

At a high level, your checklist should reflect that 1.x removed long-deprecated API surface, replaced `httpx` with its maintained fork `httpx2`, and requires Python 3.10 or later. No method was restructured. After installing 1.x, the output of `pyright` or `mypy` gives you a further cross-check on the call sites that need edits.